Controlling what an AI agent can execute and reach during its work is the design goal of a secure runtime that NVIDIA publishes as open source. Anthropic says the runtime enforces policies on every action and that all agent behavior is governed and monitored by it. Licensed under Apache 2.0 and obtainable from GitHub or NVIDIA's developer resources page, it is named NVIDIA OpenShell.